Custom Claude widgets, the Home Screen widgets that Claude makes in a chat (beta on Pro, Max, and Ultra), require the latest version of the Claude app on an iPhone with iOS 26.4 or later or an iPad with iPadOS 26.4 or later. On older versions, the Widgets entry is missing from the Add Widget list. The extra large size has its own requirement: an iPhone with iOS 27.